**No switch to flip for this model**

After reading about Claude Mythos 5, a two-person startup that makes a honeypot monitoring tool goes looking for a checkbox or a higher plan that would unlock it. One founder suggests simply typing `claude-mythos-5` into their config file.

Knowing the model ID isn't enough. Claude Mythos 5 is available only to organizations that Anthropic has verified through one of its verification programs, and the way to request access is to apply to the program that covers the organization's use case. The Cyber Verification Program (https://support.claude.com/articles/14604842) is one such program. The founders' next step is to check whether it covers what their honeypot tool does and, if so, apply as an organization. The tool can call the model only once the startup is verified.